As a beta feature, the SDK tool runner, which executes tools automatically when Claude calls them, is supported on these platforms, each with beta status:

- Claude API
- Amazon Bedrock
- Amazon Bedrock (bedrock-runtime)
- Claude Platform on AWS
- Claude Models on Google Cloud (Anthropic managed)
- Claude Models on Google Cloud (Google managed)
- Microsoft Foundry